Solid black boxes appear in a ReportLab-generated PDF where Unicode subscript characters (₀₁₂₃₄₅₆₇₈₉) or superscript characters (⁰¹²³⁴⁵⁶⁷⁸⁹) were used, because those glyphs are missing from ReportLab's built-in fonts. This explanation, along with the rule never to put such characters in ReportLab PDFs, is given in the `pdf` skill that Anthropic publishes for Claude in its anthropics/skills GitHub repository.